After a restart, a newsroom's tip-monitoring agent takes ages to catch up. The developer finds that it fetches one batch from the MCP server, sleeps 30 seconds, and repeats, even when a long queue is waiting.

The loop ignores the `hasMore` field. In the MCP Events extension (SEP-3415, Final, created 2026-10-05), each `events/poll` response uses `hasMore` to say whether more events are available beyond the returned batch, and it decides which timing rule applies.

With `hasMore: true`, the client SHOULD poll again immediately using the updated cursor and disregard `nextPollMs`, so that the backlog drains. With `hasMore: false`, the client waits `nextPollMs`, the server's recommended delay in milliseconds, before polling again. The fix is to check `hasMore` first and apply the 30-second sleep (`"nextPollMs": 30000`) only once it turns `false`.